**Q: I'm writing a wrapper for Zoom Phone shared line groups and the ID in the URL seems to change names on me. What are the basic calls?**

The name does change. In the Zoom Phone API inventory of the partner-built Zoom plugin for Claude, the path parameter is `sharedLineGroupId` on some operations and `slgId` on others. The five basic operations are:

```
GET    /phone/shared_line_groups                       listSharedLineGroups
POST   /phone/shared_line_groups                       createASharedLineGroup
GET    /phone/shared_line_groups/{sharedLineGroupId}   getASharedLineGroup
PATCH  /phone/shared_line_groups/{slgId}               updateASharedLineGroup
DELETE /phone/shared_line_groups/{slgId}               deleteASharedLineGroup
```

Listing and creating use the collection path with no ID. Reading one group uses `sharedLineGroupId`, while updating or deleting a group uses `slgId`.